**Nothing is moving, yet the settings stay locked**

A botanical garden's developer sees that a plant-record cleanup has gone quiet. She assumes it is out of the way and tries to change the session's agent settings, but the request returns 400.

In Claude Managed Agents (beta), the cleanup is a workflow run, the server's background execution of a program that the agent wrote to coordinate many agents. Her run is paused, and a paused run is still open. Any open run blocks an update to the session's `agent` with `"workflow_run_open"`.

Waiting is slow, because a paused run ends by itself only when its lifetime passes. That lifetime keeps passing during the pause, so the run can end with `timeout_error` and never resume. To unlock the update sooner, she sends a `user.message` asking the agent to stop its runs. If the session is `idle` with `budget_reached`, she must raise or remove the budget first.